**Troubleshooting: client errors while an agent is paused (self-hosted Claude Managed Agents)**

A pause on a self-hosted Claude Managed Agents server interrupts an agent's sessions and refuses new work until it is lifted. Client applications notice it in several ways.

**Requests fail with HTTP `400`.** Inspect `error.details.error_code`. The value `agent_paused` means the agent is paused. New sessions, messages and tool confirmations all receive this error. Tool results are still accepted, except when the same request also contains an interrupt.

**A coordinator can't start a session, though nobody paused the coordinator.** Check its subagents. If a coordinator lists the paused agent as a subagent, its new sessions get the same `agent_paused` error.

**Code throws when it reads a session's status.** During the pause, each session that hasn't ended returns `status` (`Status` in C# and Go) as an object shaped like the agent's own status, where a string would normally appear. The C#, Java, PHP, Ruby and Rust SDKs can throw an error on reading it.

**The console seems to contradict itself.** The server's console may label the agent **Pausing…** or **Paused** and still list its sessions as **Idle**. An **Idle** session therefore doesn't show that the pause was lifted.

**The agent's creator can't unpause it.** With the built-in roles, an administrator's pause can be removed only by an administrator. The server API key counts as one, and an administrator who pauses an already paused agent takes over a non-administrator's pause.